# Decision guide: which capabilities should a Claude Code channel declare?

A channel is an MCP server that pushes events into a Claude Code session. The feature is in research preview, and Team and Enterprise organizations must enable it explicitly. Two questions settle the optional capabilities in the `Server` constructor, shown here in TypeScript.

**Does the sender need an answer?**

If not, as with a CI alert, build a one-way channel and omit `capabilities.tools`. Claude handles the event inside the session by reading files, running commands, or doing whatever the message calls for, and nothing travels back through the channel.

If so, as with a chat bridge, build a two-way channel. It declares `tools: {}` next to the channel capability and exposes a reply tool, which is what replies depend on.

```ts
import { Server } from '@modelcontextprotocol/sdk/server/index.js'

const mcp = new Server(
  { name: 'your-channel', version: '0.0.1' },
  {
    capabilities: {
      experimental: { 'claude/channel': {} },
      tools: {},  // omit for one-way channels
    },
    instructions: 'Messages arrive as <channel source="your-channel" ...>. Reply with the reply tool.',
  },
)
```

**Should tool use be approved remotely?**

Permission relay means that Claude Code forwards tool approval prompts to the channel, where you approve or deny them away from the terminal. It is an opt-in for channels with a trusted sender path, controlled by `capabilities.experimental['claude/channel/permission']`:

| Value | Effect |
| :- | :- |
| `{}` | The channel declares that it can receive relay requests. |
| Key omitted | The channel opts out. |
| `false` | The channel opts out, except that Claude Code versions before v2.1.234 treated it as declared. |